# Code review: `applyFlagSettings()` calls that don't do what they appear to

The submitted TypeScript Agent SDK code adjusts a streaming-input session through its `Query` object `q`. The variables `dirs` and `nextAgent` are defined elsewhere.

```typescript
await q.applyFlagSettings({ permissions: { additionalDirectories: dirs } }); // 1
await q.applyFlagSettings({ permissions: { defaultMode: "default" } });      // 2
await q.applyFlagSettings({ agent: nextAgent, ultracode: true });            // 3
await q.applyFlagSettings({ agent: undefined });                             // 4
await q.applyFlagSettings({ effortLevel: null, ultracode: null });           // 5
```

**Line 2 has two problems.** `permissions.defaultMode` doesn't change a running session's permission mode, so this needs `setPermissionMode()`. The call also undoes line 1, because successive calls shallow-merge top-level keys and this `permissions` object replaces the earlier one completely.

**Line 4 clears nothing.** JSON serialization drops `undefined`, and the value that clears a key is `null`. Most cleared keys fall back to the `settings` option of `query()` and then to lower-precedence sources. `model` differs: clearing it resets to Claude Code's default model even when a settings file sets one.

**Changing line 4 to `agent: null` won't restore the startup agent.** From the next turn the main thread runs with no agent, regardless of the `agent` option of `query()` or an `agent` in a settings file. If `nextAgent` applied its own model, the session goes back to the model it resolved at startup.

**Line 5 resets state instead of falling back.** `effortLevel: null` selects the model's default effort level, ignoring the `effort` option of `query()` and any settings-file value. `ultracode: null` behaves like `false` and doesn't bring back a settings-file value. On its own it leaves effort unchanged, so the effort change on this line comes from the `effortLevel` key.